A logistics firm's operations director, Tobias, has been told that rewriting the old billing software will take years. He has two worries: the length of the project, and the chance that pricing rules buried in the old code get lost along the way. He asks whether any company has shortened the work without dropping those rules.

The description of the on-demand Anthropic and Deloitte webinar "Transform Legacy Systems into Strategic Assets: Code Modernization with AI" speaks to both points. It says enterprises are using Claude Code together with tested AI-driven software development life cycle frameworks, meaning structured methods for the stages of building software, to achieve modernization outcomes "in weeks, not years." According to the same description, they do this while preserving critical business logic, which is the category Tobias's pricing rules fall into, and while reducing risk. These claims are the webinar's own, and Tobias can watch it to hear them presented.